Rosa manages a veterinary clinic whose appointment records sit in a relational database. Whenever she wants to know something like "which vets saw the most cats last spring," she emails her nephew and waits for him to write the query.

What she is missing is Text to SQL, a natural language processing task that turns a human-readable question into a structured SQL query. With such a system in place, she would type her question in plain English and the database would receive valid SQL. Claude is a good fit for the conversion step because it can understand context, interpret complex queries and generate accurate SQL statements. Her nephew can build this by following the Claude Cookbook guide "Text to SQL with Claude," which calls the model `claude-sonnet-5-5` through the `anthropic` Python package.